**Does the Claude for Legal employment plugin handle differences between states?**

It does, and the README of the employment-legal plugin calls jurisdiction awareness "the whole point." The example it gives is final pay: California final pay is due on the last day, while New York's is due on the next regular payday.

The plugin learns your jurisdictional footprint, meaning the states and countries where you have employees, during its first-run interview. Its skills intentionally do not store substantive legal rules such as final-pay timing. Every jurisdiction-specific rule is researched and cited at the time of review, so the session needs access to the research tools you rely on. Each output is a draft for attorney review.